During a cleanup, an engineer on a bus-timetable assistant moved all HTTP calls into one shared helper that sends only a minimal set of headers. Since then, following a subagent's live text fails with a 404. The session ID, the thread ID and the path have all been checked twice and are right.

The helper dropped a required header. Event deltas, which preview an agent's response text while it is generated, are a beta part of Claude Managed Agents, and requests that use them must send the beta header `managed-agents-2026-04-01`. Session thread endpoints such as `GET /v1/sessions/{session_id}/threads/{thread_id}/stream` are beta-gated. Without any managed-agents beta header they don't exist, so the answer is a 404 on the stream URL.

Restoring the header in the shared helper resolves this case. A 404 that remains afterward means that the path or an ID is wrong.